**The six steps of a RAG pipeline for Claude**

Retrieval-augmented generation (RAG) finds the part of a document that is relevant to a question and hands it to Claude together with the question. The Claude Academy course on Claude with Google Cloud's Vertex AI lays out the complete pipeline in six steps:

1. Chunk the source text into manageable pieces.
2. Generate an embedding, a list of numbers that represents the text, for each chunk.
3. Store the embeddings in a vector database, a database optimized for storing, comparing and searching such lists of numbers.
4. Embed the user's query with the same embedding model.
5. Find the stored embeddings that are most similar to the query's embedding.
6. Build the final prompt for Claude.

The steps fall into two phases. Steps 1 through 3 are preprocessing: the documents are chunked, embedded and stored ahead of time, and the system then waits for a query. Steps 4 through 6 run automatically every time a user submits a query, so each question gets its own search for relevant context.

Step 6 is where retrieval meets generation. The application takes two things, the user's question and the most relevant text chunk that the vector database search identified, and combines them into one prompt. Claude receives that prompt and generates a response informed by the chunk.

This arrangement is what lets Claude answer from a developer's specific documents rather than only from its general training knowledge. The relevant passage reaches Claude as part of the prompt for that query.